**Any example of a Claude skill that actually runs code?**

The `pdf` skill in Anthropic's skills repository (github.com/anthropics/skills) is the one to read. It has three parts: the instructions, two reference files that cover less common tasks, and a `scripts/` folder. Claude runs those scripts to fill forms and extract tables.

That layout is the pattern to follow when your own custom skill needs executable steps. Borrow the folder layout and frontmatter, and replace the instructions with yours. Keep in mind that scripts are optional in a skill: the recommended approach is to begin with Markdown instructions in `SKILL.md` and add a script only when a step needs code.